**Is the Tunnels API stable?**

*I assumed everything under `/v1/` in the Claude API was generally available and would get a deprecation notice before changing. Does that apply to `/v1/tunnels`?*

It doesn't. The Tunnels API of the Claude API is in research preview, and it may change without a deprecation period. Code that calls an endpoint such as `POST /v1/tunnels/{tunnel_id}/rotate_token`, which rotates a tunnel's connector token, can't count on advance warning before the behavior shifts.

The preview also has an opt-in requirement. Requests to the Tunnels API must carry this header:

```
anthropic-beta: mcp-tunnels-2026-06-22
```

With curl, that is `-H 'anthropic-beta: mcp-tunnels-2026-06-22'` added to each Tunnels API request.